**Q: When driving the computer-use-demo UI with `drive.py`, how do I choose the thinking mode or switch on token-efficient tools? I don't see positional arguments for them.**

Both are environment variables. In the `verify` skill of Anthropic's claude-quickstarts computer-use-demo, `THINKING=Off|Adaptive|Extended` makes the Playwright script click that thinking radio button in the sidebar, and `TOKEN_EFFICIENT=1` ticks the checkbox labeled "Enable token-efficient tools beta". The skill's example run sets adaptive thinking and uses port 18501, model `claude-sonnet-5`, tool version `computer_toolset_20260801` and a 240-second wait:

```sh
THINKING=Adaptive python drive.py 18501 claude-sonnet-5 computer_toolset_20260801 \
  "Take a screenshot, then zoom in on the taskbar and list the icons." out/ 240
```